A head of people has a finished hiring plan for Spain and now has approval to hire in Mexico too. She would like to copy the plan, swap the country name and skip a second round with outside lawyers.

The international-expansion skill in the employment-legal plugin of Anthropic's claude-for-legal repository warns against that shortcut. Its output includes a jurisdiction assumption notice saying that the plan frames the expansion to the single country identified in intake, the opening round of questions. The notice ends: "If the plan is adapted for another country later, re-run the briefing." The briefing is the structured request sent to outside counsel.

The notice gives its reason. Local employment law, tax rules, employee-representation obligations and data-protection requirements vary materially by country, region, industry and headcount, and they change frequently. For Mexico she needs the briefing run again.